Renée administers software for an accounting practice. She added a vendor's server to Claude Desktop expecting the app to introduce itself to the vendor's login service, but staff get "Couldn't connect to {server} because it doesn't support automatic client registration", with the server's name filled in.

That message, or a `main.log` entry saying the authorization server does not support dynamic client registration, means the managed MCP server's **OAuth** setting is **Auto-register** while the identity provider (the vendor's OAuth service) requires a client that the administrator registers. Renée registers a public client at the identity provider with this redirect URI:

```text
http://127.0.0.1:53280/callback
```

She then opens the server's entry under **Managed MCP servers** on the **Connectors** page of the Enterprise Admin Console, sets **OAuth** to **Bring your own client**, and fills in **Client ID** with the new client's ID.